**The practice profile in Anthropic's ai-governance-legal plugin**

The ai-governance-legal plugin, part of Anthropic's claude-for-legal GitHub repository, begins its work with a skill named cold-start-interview. The skill interviews an AI governance team and records what it learns in a practice profile, a file stored at `~/.claude/plugins/config/claude-for-legal/ai-governance-legal/CLAUDE.md`. Three kinds of document feed that profile: the team's AI policy, a reference impact assessment and its key vendor AI agreements.

The interview aims to learn four things about the team: what role the company plays in the AI supply chain, which regulations actually apply to it, where its red lines for AI use cases lie, and what a good impact assessment looks like at that company. These answers go into the plugin config so that every other skill in the plugin reads from the same understanding.

Role in the supply chain is settled first. The skill holds that AI governance postures vary enormously, and that a company building AI products for enterprise customers has almost nothing in common with one deploying off-the-shelf AI tools internally. It describes builder obligations and deployer obligations as "nearly opposite exercises", which is its reason for working out which kind of company it is talking to before anything else.

Not every answer belongs to this one plugin. The skill separates general company questions from plugin-specific ones. Practice setting, company name, industry, what the company sells, size, jurisdictions, regulators, risk appetite and escalation names belong in a company profile shared across the claude-for-legal plugins, and they should not be asked again once that profile exists. Playbook positions, review framework, house style, supervision model and similar matters stay with each plugin.